Running Claude on issues and pull requests without the Claude GitHub app is possible. By default the Claude Code GitHub Action, found at anthropics/claude-code-action, authenticates through that app, which depends on an OIDC token. Anyone who prefers to skip the app can instead pass the action a token of their choosing for Claude to work with. The input that takes it is named `github_token`.